**Q: My Zoom Cobrowse token server is up and running. What do I send it, and what comes back?**

Send a POST to the token service's base URL with a JSON body of three fields: `role`, `userId` and `userName`. Set `role` to `1` for a customer or `2` for an agent. The response is a JSON object whose `token` field holds the JSON Web Token (JWT).

The Zoom Cobrowse SDK get-started guide in the Zoom plugin for Claude, in Anthropic's knowledge-work-plugins repository, shows the exchange:

```javascript
// POST https://YOUR_TOKEN_SERVICE_BASE_URL
{
  "role": 1,           // 1 = customer, 2 = agent
  "userId": "user123",
  "userName": "John Doe"
}

// Response
{
  "token": "eyJhbGciOiJIUzI1NiIs..."
}
```

These request names differ from the JWT payload's own field names, which are `role_type`, `user_id` and `user_name`.